An invoice-processing service asks Claude for JSON and then wraps the call in a retry loop, because now and then a field goes missing and the parser fails. The team avoids beta features in production, so they kept the loop.

Structured outputs, which guarantee that Claude's responses conform to a schema, left beta on the Claude API on January 29, 2026. That applies to Claude Sonnet 4.5, Claude Opus 4.5 and Claude Haiku 4.5. No beta header is required, and the release brought expanded schema support and improved grammar compilation latency.

Platform makes a difference. As of that date, structured outputs remained in beta on Amazon Bedrock and Microsoft Foundry. If the invoice service calls one of those three models through the Claude API, it can adopt the feature within its no-beta rule, placing the format under `output_config.format`.